**Match against the newest list, and confirm EFS access**

Repeating a customer match with the newest Enterprise Frontier Safeguards (EFS) eligibility list is the first move when the Claude Console doesn't list the version you used earlier under **Eligibility list version**. A separate gap has a separate remedy: verifying that your organization has access to EFS addresses a **Programs** page that shows no **Configure** control.